**Q: My understanding is that the ops archetype in launch-your-agent ships its fix automatically once it has diagnosed an alert. Correct?**

No, it halts before that point. The archetype is named "Ops responder with approval" in the examples bank of Anthropic's launch-your-agent skill for Claude Managed Agents. Its v0, the first version to build, takes an alert or event, investigates, drafts the fix or pull request (PR), and then stops and waits for human approval.

The pattern comes from the `sre_incident_responder` cookbook, which runs from a pager alert through investigation and an opened PR, pauses for human approval, and then merges. For later versions, the bank suggests wiring the agent to the founder's alerting webhook, adding custom tools into their backend, and using `always_ask` gates.